Stairwell is a small cybersecurity company located in North America and a customer of the Claude Platform. According to Anthropic's case study on the company, Stairwell uses Claude to analyze and summarize complex security data. That work helps protect companies from sophisticated cybersecurity threats, and it gives those companies the confidence to know if, when, and where malware has ever been on their systems.